**Skipping the upload errors altogether**

Zanele has spent a morning fighting refusals from `claude --cloud`. First her git version was too old, and then her checkout layout wasn't supported. She is about to reclone everything into a fresh folder.

Those requirements belong to the bundle upload, which Claude Code uses to send a local repository to a cloud session, for example when a github.com repository doesn't have the Claude GitHub App. Connecting GitHub with `/web-setup` doesn't prevent the upload in that case. Because her repository is on GitHub, she can avoid the upload and its requirements entirely:

1. Push her branch.
2. Install the Claude GitHub App on the repository.
3. Start the session again with `claude --cloud`.

The cloud VM then clones from GitHub at her current branch, so it sees what she has pushed.